**Create Enrollment URL on Claude Platform on AWS**

Create Enrollment URL, an endpoint of the beta User Profiles API, is called on Claude Platform on AWS at the regional host `aws-external-anthropic.$AWS_REGION.api.aws`. The curl request is signed with AWS SigV4, passes the session token in `x-amz-security-token`, and names the workspace in `anthropic-workspace-id`:

```bash
curl https://aws-external-anthropic.$AWS_REGION.api.aws/v1/user_profiles/$USER_PROFILE_ID/enrollment_url \
    -X POST \
    -H 'anthropic-version: 2026-10-21' \
    --aws-sigv4 "aws:amz:$AWS_REGION:aws-external-anthropic" \
    --user "$AWS_ACCESS_KEY_ID:$AWS_SECRET_ACCESS_KEY" \
    -H "x-amz-security-token: $AWS_SESSION_TOKEN" \
    -H "anthropic-workspace-id: $ANTHROPIC_AWS_WORKSPACE_ID"
```

The response contains a link that sends the profile's end customer to the Verification Portal. On the Claude API, an action URL replaces it.